**Q: I've written plenty of "revenue beat" paragraphs. What does the earnings-analysis skill in anthropics/financial-services expect that paragraph to contain?**

The sample results bullet on page 1 of the skill's report template does five things. It measures quarterly revenue against two benchmarks, the firm's own estimate and consensus. It names the specific driver of the result. It gives year-over-year (YoY) growth for individual segments next to the estimates for them. It notes which products or initiatives management highlighted as growth drivers. Finally, it links the beat back to a point in the investment thesis. The sample opens with this placeholder sentence:

```
Q[X] revenue of $X.XB exceeded our $X.XB estimate by X% and consensus by X%,
driven primarily by [specific driver].
```